Session creation on a self-hosted Claude Managed Agents server doesn't require a worker, the process that polls an environment for work. The session starts either way. With no worker present, it stalls at the first call that needs one, and no error is reported. Keep a worker polling each environment to avoid this. MCP tools and web tools are the exception, since they run without a worker.